**I read that a Managed Agents workflow tops out at 1,000 agents, yet I counted more than 1,000 threads for one run. Is the cap broken?**

No, the cap counts agents that the workflow starts, and threads can outnumber them. In Claude Managed Agents (dynamic workflows, beta), a workflow is a program an agent writes to run many agents, and it may start 1,000 of them across the entire life of its run. The server can rerun a failed agent on a fresh thread, which is how a run can end up with more than 1,000 threads.

When a workflow does request an agent beyond the 1,000, the server doesn't start it, and the run ends with `thread_limit_error`.